**Worked example: filing an expense report with Claude in Chrome**

Dana has a hotel confirmation, a flight confirmation, and her company's expense site open in three Chrome tabs, plus a photo of a taxi receipt. She uses Claude in Chrome, Anthropic's browser extension for paid plans, on a Mac.

**Grouping the tabs.** Dana drags all three tabs into Claude's designated tab group. Claude can now view and interact with every grouped tab at once, so she doesn't have to flip between them to compile dates and amounts.

**Signing in.** The expense site wants a login. Dana uses 1Password for Claude, which is in beta on macOS, so Claude asks 1Password for the login rather than halting at that page. She approves the request with biometrics, as she does for each one. Because 1Password fills the credential directly, her password and one-time code are never visible to Claude.

**Pointing at a field.** The form has two similar amount boxes. Dana captures a screenshot of the screen region containing the right one and shares it, which is much faster than describing the layout in words. Uploading an image is the other way to share visual context.

**Attaching the receipt.** She gives Claude the taxi photo and tells it where on the report to upload it. The same approach covers form attachments and picture uploads.

**Moving on.** Dana switches to another tab. Claude continues the multi-step workflow in the background, which holds as long as Chrome stays open. She has enabled notifications, so she gets an alert when Claude needs permission or completes the task.